A fetched URL that encodes chat content is a residual risk for every agent that researches on the web, and the Chat SDK × Claude Managed Agents quickstart acknowledges it as real. The quickstart still leaves egress unrestricted, on the grounds that its sandbox contains neither a shell a hostile page could run nor secrets it could steal. That reasoning comes with a condition in the quickstart's `skill.md`: if a fork deals with sensitive conversations, it should use an allowlist under the networking mode called `limited`.